**When rescanning a plugin version cannot help**

Some content scan errors happen before the scan looks at what a plugin's files say, because the version's archive was refused or could not be processed. Retrying achieves nothing in that situation. The archive itself has to be fixed and stored as a new version. You can recognize the case in the Plugins API by a `content_scan` object with `status` set to `errored` and `reason` set to `scan_invalid_archive`.